A game developer usually runs Claude Code in auto mode and has named a backup model for the moments when his primary model is overloaded. In ordinary sessions the backup takes over, but in auto mode Claude Code passes it by.

The cause is a filter on the fallback model chain, the ordered list of models set with `--fallback-model` or the `fallbackModel` setting. In auto mode, Claude Code skips any model in the chain that auto mode doesn't support. It applies the same skip in plan mode while the classifier reviews commands.

His fix is to add a model that auto mode supports to the chain, either as another comma-separated value in the flag or as another element of the `fallbackModel` array. Anyone who uses either mode should do the same. Only three models count after duplicate removal, so the supported one must be among them.